Stream-first is the Claude Managed Agents pattern of opening a session's event stream before sending the user message. The reason is that the stream delivers only events that occur after it opens. In the Ruby SDK's beta namespace, `stream_events` therefore comes ahead of `send_`:

```ruby
stream = client.beta.sessions.events.stream_events(session.id)

client.beta.sessions.events.send_(
  session.id,
  events: [{
    type: "user.message",
    content: [{type: "text", text: "Summarize the repo README"}]
  }]
)
```